**The file changed on disk, the stored memory did not**

You inspect a self-hosted sandbox mid-session and find an extra line in a memory file, yet the memory store itself shows the original text. In Claude Managed Agents (beta), this is expected for a store attached with `access: "read_only"`. Some routes to the filesystem are not blocked locally, and whatever they change is never sent to the store. Those routes are the `bash` tool, a custom tool served from the sandbox, and an MCP server served from the sandbox.